"Sign in to what?" asks the only developer at a moving company. Its dispatchers use Claude through a vendor's quoting app, the vendor has sent an application link, and the company has never set up anything of its own with Anthropic.

Having no Claude organization doesn't block the start. The link opens the Verification Portal, Anthropic's site for applying to programs, including Enterprise Frontier Safeguards (beta). After opening it, the developer creates an organization and selects **Company or organization**. A company that already has an organization signs in to that one instead.

An individual account can't apply. The applicant needs the Organization Admin role in the company's organization on the Claude API and a sign-in with a work email address on the company's domain. The application is meant for established organizations that Anthropic can verify from public records.